Halfway through editing a wedding video, Deshawn wants the rest of his desktop cleaned up. One folder, holding the footage for that edit, has to stay exactly where it is until he delivers the film.

When he starts the organizing task in Claude Desktop and grants desktop access, he should tell Claude what it shouldn't touch. The folder for a project in progress is the typical example, and naming it is one of the steps for getting started, so it belongs in his opening message. He could write: "Please help organize my desktop based on the contents of the files. Don't touch the Okafor_wedding folder, because I'm in the middle of that project." With the exclusion stated before any sorting begins, Claude has the rule in hand as it categorizes everything else.